A developer at a meal-kit company built an agent that drafts the grocery order every Sunday night. To test it on a Tuesday, she keeps editing the schedule to fire two minutes ahead and then changing it back.

A manual run replaces that workaround. In Claude Managed Agents (beta, header `managed-agents-2026-04-01`), a scheduled deployment normally creates sessions when its cron schedule fires, but it can also be triggered on demand with `POST /v1/deployments/{deployment_id}/run`. In the Python SDK:

```python
client.beta.deployments.run(deployment.id)
```

The call creates a session immediately and writes a deployment run record with `trigger_context.type: "manual"`, which distinguishes it from scheduled runs, whose type is `"schedule"`. This is the way to test a deployment before committing to its schedule.

Manual runs work even while the deployment is paused, so she can pause it, test the grocery order by hand, and unpause once the output looks right.